The install finished for a news publisher's archive-search tool, but the developer never saw the hostname Claude should call. She needs it to test from a Messages API request.

That hostname is built on the tunnel domain. After the Anthropic Helm chart for MCP tunnels (research preview on Claude Platform) is installed with programmatic access and an empty `tunnel.id`, the setup component stores the domain in the `mcp-tunnel` Secret. She can decode it directly:

```bash
kubectl -n mcp-tunnel get secret mcp-tunnel \
  -o jsonpath='{.data.tunnel-domain}' | base64 -d
```

The Claude Console shows it too. She opens the MCP tunnels page at `platform.claude.com/workspaces/default/resources/mcp-tunnels`, selects the workspace holding the tunnel in the sidebar's workspace picker, and opens the tunnel's detail page. The test URL has the form `https://<route>.<your-tunnel-domain>/<path>`, where `<route>` is a key from `gateway.config.routes` and `<path>` is where the upstream MCP server serves.